Claude Tag domain entries, the allow and block rules stored in a Bundle, have no effect on GitHub API requests, Git operations on GitHub, or web search in an Anthropic-hosted environment. The GitHub traffic is controlled by the repositories that Claude can use. Web search is controlled by no network setting, because it runs on Anthropic's servers. The entries belong to the Claude Tag API, which is in beta and offered only to Claude Enterprise organizations.